**Put `your-org/tools-*` in Claude Code's `strictKnownMarketplaces`. Matches nothing. Why?**

Partial wildcards are invalid in that plugin marketplace allowlist. The `*` has to replace the entire repository name, so Claude Code ignores `your-org/tools-*`, and also `*/plugins`, and neither one matches anything. The supported form is the owner wildcard, available in Claude Code v2.1.223 or later:

```json
{ "source": "github", "repo": "your-org/*" }
```

That entry allows every repository under `your-org`. On the allowlist the comparison is case-sensitive, so spell the owner with the right capitalization. For `ref`, the wildcard follows the exact-match rules: the value must be equal on both sides or absent on both. Any `path` inside the repository matches unless the entry pins a specific one.